**Q: I was going to send a little glossary along with my eval's `report.html`, since my metric ids are abbreviations. Is that the normal practice with the claude-api skill?**

Put the meaning in the report instead. In the full eval viewer, the metric panel above the Eval table should read cleanly without explanation, so needing a glossary is a sign that the panel isn't ready. A cryptic metric id needs a `label`.

Display fixes of this kind are made in `_state.json` or in the runner's `grade` output. After the change, rebuild the report by running the Node builder on `.claude/hillclimb/<flow>/`, then reopen `report.html` and check that the panel makes sense to someone who didn't write the grader.